Someone who wanted to learn prompt engineering with Claude, meaning the craft of writing effective prompts, was pointed to two resources as of July 2, 2024. That date marks the publication of Anthropic's Claude Cookbook guide on retrieval augmented generation, whose end-to-end evaluation includes a reference answer on recommended learning methods. One recommendation was a tutorial on GitHub and the other a tutorial in Google Sheets, known as the GitHub prompting tutorial and the Google Sheets prompting tutorial.